After weeks in a disposable browser, a restaurant reservation agent is about to book real tables, and its author wants a launch checklist. The agent uses the browser toolset, a beta feature of the Python and TypeScript SDKs, with a driver: the code that operates the browser.

Six steps come before running that driver against anything but a throwaway browser:

1. Write a URL policy that refuses every `navigate` URL the task doesn't need.
2. Intercept requests in the driver, and apply the same rules to each request.
3. Put egress policy on the container, so the network blocks what the driver can't see.
4. Confine uploads and downloads, or leave uploads off.
5. Gate consequential members (the toolset's actions) with `confirm`.
6. Isolate the browser host in a dedicated container or VM for each session.

They matter because a page can attempt to reach internal services, pull files, or trigger real actions.